Code that reads a Claude Messages API stream finds fetched web content in a `content_block_start` event that arrives after the retrieval pause. Its block is a `web_fetch_tool_result`, which wraps a `web_fetch_result` containing the `url` and a `document`:

```sse
event: content_block_start
data: {"type": "content_block_start", "index": 2, "content_block": {"type": "web_fetch_tool_result", "tool_use_id": "srvtoolu_xyz789", "content": {"type": "web_fetch_result", "url": "https://example.com/article", "content": {"type": "document", "source": {"type": "text", "media_type": "text/plain", "data": "Article content..."}}}}}
```

To tie the result to its call, look earlier in the stream for the block whose `id` equals `tool_use_id`. That is the `server_tool_use` block named `web_fetch`, opened by its own `content_block_start`, with the URL streamed as `partial_json` in `input_json_delta` deltas of `content_block_delta` events. More of Claude's response follows the result.